Two variants of a Claude prompt can score identically on one measure and differ on another. That happened in a measured comparison of a cleaned opener with and without a forced-reasoning block: the partial-credit diagnostic shifted between the variants even though the quality gate being held showed no difference at all. The exact match on the gate did not mean the variants matched on everything measured. This is what it means to say that an ablation tie is metric-relative.